A plugin author at a newsroom sees his zipped collection pass its trial check, but he would still like a list of lesser problems to tidy up before release.

That list is `plugin_warnings` in the report from Validate Plugin Marketplace Archive (`POST /v1/organizations/plugin_marketplaces/validate_archive`), a Plugins API endpoint. There is one entry per plugin that has warnings, with the plugin's `name` as declared in `marketplace.json` and a nested `warnings` array. In this sample, each item has an `error_code` and a `message`:

```json
{
  "name": "name",
  "warnings": [
    {
      "error_code": "marketplace_sync_zipball_symlink_dangling",
      "message": "message"
    }
  ]
}
```

His script needs two loops, one over plugins and one over each plugin's warnings. Warnings never turn the report's `valid` field false. The Plugins API is limited to Claude Enterprise organizations, and is unavailable to Claude Platform (Claude Console) organizations or with HIPAA readiness enabled.